# Decision guide: do Claude for Government tenant restrictions fit your need?

Tenant restrictions let an agency's network administrators limit which Claude for Government tenants can be reached from their network. The agency's proxy adds an `Anthropic-Allowed-Tenant-Ids` header naming the permitted tenants, and requests that authenticate as any other tenant are refused. These questions help you decide whether to use the feature.

**Might people on your network hold accounts in several agencies' tenants?** This is the situation the feature addresses. A contractor who supports several agencies is the typical case, where you want work done from your network to stay within your own tenant.

**Do you need more than the browser covered?** The check applies to every way of reaching Claude for Government:

- the web application, including the tenant and organization admin portals
- the desktop application
- Claude Code
- the Claude for Microsoft 365 add-ins
- direct API calls
- SCIM directory provisioning, the Compliance API and the Analytics API

**Are you looking for a switch in an admin portal?** There is none. Nothing is enabled on the Claude for Government side, and the header alone triggers enforcement. The project therefore belongs to whoever operates your outbound proxy or secure web gateway.

**Can devices reach Claude for Government without passing through the proxy?** Those requests, such as ones from a device that is off your network, carry no header and are not restricted. Combine tenant restrictions with your existing controls that force managed devices to route through the appliance.